**Data retention modes and Claude Opus 5.6**

A data retention mode on Amazon Bedrock determines whether Claude Opus 5.6 will run for an account that lacks zero data retention confirmation from Anthropic or AWS. The model needs a mode that keeps prompts and responses, `aws_review` being one. Where retention is already on, perhaps enabled for Claude Fable, Opus 5.6 traffic is retained as well. Where it is off, Bedrock rejects the requests. The steps for enabling 30-day retention are on the model's card among AWS's Anthropic model cards.